# How to leave a long Claude Code task running

Two Claude Code settings shape what happens when you step away from a long task: one handles claude.ai usage limits, and the other handles scrolling.

**Step 1: decide what a usage limit should do.** The Boolean `autoContinueAtUsageLimit` needs Claude Code v2.1.234 or later and defaults to `true`. With that default, a session stopped by a claude.ai usage limit waits where it is and picks the task back up automatically after the reset. Setting it to `false` stops Claude Code from beginning that wait on its own, although the usage-limit options menu still lets you start one by hand.

**Step 2: put the key where it is read.** Claude Code takes this key from user settings (`~/.claude/settings.json`), the `--settings` flag, and managed settings only. If none of those three sets it, a project file (`.claude/settings.json`) or local file (`.claude/settings.local.json`) that sets the key switches automatic continue off instead of being ignored. The simplest route is to run `/config` and change **Continue automatically at usage limit**, which saves to user settings. That row is hidden whenever managed settings or `--settings` set the key.

**Step 3: choose how the view moves.** In fullscreen rendering, `autoScrollEnabled` (Boolean, default `true`) keeps the conversation following new output to the bottom. Use `false` to hold your scroll position while Claude works; permission prompts still show up below the transcript. Any settings file accepts this key, and `/config` lists it as **Auto-scroll** when fullscreen rendering is on, writing it to user settings.

A user settings file that resumes after limits and keeps your place while you read:

```json
{
  "autoContinueAtUsageLimit": true,
  "autoScrollEnabled": false
}
```